# External key configs in the Claude API: the list operation

Among the beta organization endpoints of the Claude API is List External Keys, reached with `GET /v1/organizations/external_keys`. It returns the external key configs that belong to the organization making the call. The configs come back sorted by creation time, with the most recently created one at the top.

The response body has two top-level members. `data` is an array of `BetaExternalKey` objects, one per config. `next_page` is either an opaque cursor string that leads to further results, or null once nothing is left to fetch.

Anthropic's sample response shows what a single `BetaExternalKey` looks like. These are the fields in that sample:

- `id` identifies the config, for example `ekey_01SDCCSbTxrXDpWc1phhtcfK`.
- `type` holds the value `external_key`.
- `display_name` is `prod-us-key` in the sample, and `geo` is `us`.
- `attachment` is an object, shown as `{"type": "attached"}`.
- `created_at` and `updated_at` are timestamps such as `2024-10-30T23:58:27.427722Z`.
- `user_profile_id` appears as `uprof_01SDCCSbTxrXDpWc1phhtcfK`.
- `provider_config` is a nested object with the provider details.

The sample key is an AWS one, so its `provider_config` has `type` set to `"aws"`. Three more members accompany it: `kms_arn`, which is the ARN (Amazon Resource Name) of an AWS KMS key; `region`, given as `us-east-1`; and `role_arn`, the ARN of an IAM role, given as `arn:aws:iam::111122223333:role/anthropic-cmek`.

Because of the newest-first order, the first element of `data` on the first page is the config that the organization created most recently.